For a Slack thread to continue as one conversation with a Claude Managed Agent, later messages have to reach the session that handled the first one. The approach given in `skill.md` of the Slack bridge quickstart in the anthropics/claude-quickstarts repository has two parts. A cache records `thread_ts → session_id`, linking each Slack thread to its Managed Agents session. Follow-ups then skip `sessions.create`, which the bridge otherwise calls for every @mention, and go to the cached session through `sessions.events.send`.